**Which RAG work waits for a user's question?**

Embedding a query, searching the vector database and assembling a prompt for Claude all need a user's question, so a retrieval-augmented generation (RAG) application performs them after the question is submitted. The work on the document itself comes earlier. Splitting it into chunks, converting those chunks into numerical vectors called embeddings, and loading the vectors into the database are finished in advance of any query. Those three advance steps are called preprocessing.